A customer who wants to know where an order is, how a return or exchange works, or what the refund policy states does not have to leave for a support page. Those questions can be asked and answered within the conversation the customer is already having about shopping. Anthropic built this customer service ability into the shopping agent of its commerce blueprint for Claude.